The Zoho Books plugin for Claude maintains records in Zoho Books. Its Claude marketplace listing says that the user can add, update or delete customers, vendors, items and taxes through the chat. One request can carry changes across many records. The listing presents this under the heading "Keep records up to date".